Kubernetes sometimes tells Arjun's launch script that a job already exists. He runs the platform team at a food-delivery company and isn't sure whether to count that as a failure.

The script is a `spawn-runner` hook, which starts runners on demand in Claude Code self-hosted environments (public beta on Team and Enterprise plans). If he names the workload after `CLAUDE_RUNNER_ORDER_ID`, an already-exists answer is a redelivery of the same request, so that answer alone counts as success. Any other answer goes to stderr with the retryable exit 1, or, if no retry can fix it, to a `permanent` helper that prints the reason and exits 2. With a `job.yaml` that holds only the workload:

```bash
if ! out=$(kubectl create -f job.yaml 2>&1); then
  case "$out" in
    *AlreadyExists*) ;;
    *) printf '%s\n' "${out:-kubectl create failed}" >&2; exit 1 ;;
  esac
fi
```

The orchestrator's log then shows the printed message.